**Migration note: changing the model or platform of a Python browser agent**

This agent uses the beta browser toolset in Anthropic's Python SDK. `ExampleBrowser` is a made-up name standing in for a real provider's driver, the class that operates the browser.

```python
from anthropic import Anthropic
from example_browser_provider import ExampleBrowser  # made-up provider

client = Anthropic()
with ExampleBrowser() as browser:
    runner = client.beta.messages.tool_runner(
        model="claude-opus-5-6",
        max_tokens=1024,
        tools=[browser],
        messages=[
            {"role": "user", "content": "Open example.com and tell me its heading."}
        ],
    )
    for message in runner:
        print(message)
```

**Switching platform.** The line `client = Anthropic()` creates a client for the Claude API. The browser and computer toolsets are also in beta on Amazon Bedrock, Claude Platform on AWS, Microsoft Foundry, and Claude Models on Google Cloud in both its Anthropic managed and Google managed forms. To run on one of those, create that platform's SDK client in place of this one.

**Switching model.** The new model has to be one that the toolsets support. From the Opus family, the choices are `claude-opus-5-6`, `claude-opus-5-5`, `claude-opus-5` and `claude-opus-4-8`. The supported Sonnet models are `claude-sonnet-5-6`, `claude-sonnet-5-5` and `claude-sonnet-5`. The one Haiku model is `claude-haiku-5-5`. Fable is represented by `claude-fable-5-2`, `claude-fable-5-1` and `claude-fable-5`, and Mythos by `claude-mythos-5-2`, `claude-mythos-5-1` and `claude-mythos-5`.

**Switching provider.** Replace the imported package and the driver class with the new provider's, and set them up as that provider describes.

**What to preserve.** The driver instance itself remains the entry in `tools`. The `for message in runner` loop remains indented under `with`, so that the driver is open for the whole run.